**I keep seeing `"${HEADERS[@]}"` in Claude Managed Agents curl snippets. Is that some built-in variable? My shell has nothing in it.**

Nothing defines it for you. `HEADERS` is a bash array that you create during setup, right after exporting your API key:

```bash
export ANTHROPIC_API_KEY="your-api-key"

HEADERS=(
  -H "Content-Type: application/json"
  -H "x-api-key: $ANTHROPIC_API_KEY"
  -H "anthropic-version: 2026-10-21"
  -H "anthropic-beta: managed-agents-2026-04-01"
)
```

The array holds curl's `-H` options for the four common headers, including the beta header that Managed Agents uses. Each request then expands it as `"${HEADERS[@]}"` on the line after the URL, whether the call goes to `/v1/environments`, `/v1/agents` or `/v1/sessions`. Put your real key in place of `your-api-key`, and run the `export` line first, because the `x-api-key` entry reads that variable.